`resources are not supported with self-hosted environments` is a 400 error that `ant beta:sessions create` can return when it is given `--resource`, the flag that the `docker-memory/` demo in anthropics/claude-quickstarts uses to attach a memory store to a session. According to the runbook for the self-hosted sandbox demos, the error means the organization doesn't have memory on self-hosted environments enabled yet. There is nothing to fix locally.